**I thought the compliance feed only logged changes. Does just opening a document in a Claude project leave a record too?**

Views have their own activity type. The Compliance API activity feed records `claude_project_document_viewed` (object name `ClaudeProjectDocumentViewed`) when a document in a Claude project was viewed.

Each record has two required IDs: `claude_project_document_id`, the tagged ID of the viewed document such as "claude_proj_doc_01HX...", and `claude_project_id` for the project. The `filename` field is optional and nullable, so match records on the document ID and not on the name. The record also includes an `actor` field. To list only these events, filter by type:

```
GET /v1/compliance/activities?activity_types[]=claude_project_document_viewed
```